The `/validate-data` skill in Anthropic's Data Analyst plugin prescribes magnitude checks, which it calls the "smell test", for any key number in an analysis. User counts should match known MAU/DAU (monthly and daily active user) figures. Revenue should be in the right order of magnitude compared with known ARR (annual recurring revenue). Conversion rates should fall between 0% and 100% and should match dashboard figures.